Priya leads platform engineering at a logistics company with two hundred developers. Her current method for standardizing Claude Code is a wiki page asking everyone to paste the same configuration into their personal files, and half the team has drifted from it.

What she needs is managed settings, the Claude Code mechanism for organizations that want centralized control. Administrators deploy them, and they rank above both user settings and project settings, so her policy no longer depends on copy and paste.

Priya should plan around two limits. A developer can still change or add to some values, so managed settings don't freeze everything. Server-managed settings are also a client-side control, and there are cases where a Claude Code session doesn't apply them. She should check those cases before assuming that every session follows her policy.